Access to Claude Mythos 5 (model ID `claude-mythos-5`) is gated by organization. Before an organization can use the model, it must be verified through one of Anthropic's verification programs, and the Cyber Verification Program is one example of those. Requesting access means submitting an application to whichever program covers the organization's use case. The model's status, "Active (verification required)", reflects this gate.